Take a job that reads 10 million tokens and writes 2 million. On Claude Sonnet 5.6, where input is billed at $2 and output at $10 per million tokens, the base cost is $20 plus $20, or $40 in total. The same volume costs $20 when it runs at half price on input and output alike. The feature that gives this 50% reduction is the Batch API.